A setup script that revises a Claude Managed Agents agent and then starts a session on the revised definition needs the version that the revision created. No extra lookup is required in the Java SDK, because the beta method `client.beta().agents().update(...)` returns the updated agent, and calling `version()` on that result yields the new version.

```java
var updatedAgent = client.beta().agents().update(agent.id(), AgentUpdateParams.builder()
    .version(agent.version())
    .system("You are a helpful coding agent. Always write tests.")
    .build());

var session = client.beta().sessions().create(SessionCreateParams.builder()
    .agent(BetaManagedAgentsAgentParams.builder()
        .id(agent.id())
        .version(updatedAgent.version())
        .build())
    .environmentId(environment.id())
    .build());
```